Deepgram's VP of Engineering, Kris Efland, said of Claude: "Claude is the only frontier model where the surrounding system is good enough that we've reshaped our own infrastructure around it." He named the ecosystem of Claude Code, Cowork, MCP, skills and subagents as the differentiator. One instance of that reshaping is a terminal API that Deepgram open-sourced so agents could drive terminal I/O directly, which changed the tooling to suit the agent rather than the reverse.